A startup that drafts replies to restaurant reviews forecasts about $800 of Claude API usage next month. The developer wants to know whether anything will stop the service partway through the month.

The number to compare against is the monthly spend cap, the maximum an organization can spend on the Claude API each calendar month. It depends on the organization's usage tier:

| Usage tier | Monthly spend cap |
| --- | --- |
| Start | $500 USD |
| Build | $1,000 USD |
| Scale | $200,000 USD |

On Start, an $800 month passes the $500 cap, and API usage pauses when the cap is reached. On Build, the same forecast fits under $1,000. The developer can read the organization's cap under Spend limits in the Claude Console, at `platform.claude.com/spending/spend-limits`, and request a higher limit if the forecast exceeds it.